To find out whether their data is held, to have it deleted, or to opt out, a person has two routes: the page at https://enrichley.com/data-removal and the address privacy@enrichley.com. Both belong to Enrichley, the company behind a B2B lead plugin on the Claude marketplace. Enrichley says it offers CCPA/CPRA opt-outs from sale or sharing, and it cites legitimate interests under GDPR Art. 6(1)(f) as the basis for processing in cases where it is the controller.